It is Keisha's first week as a grants and gifts assistant at a hospice foundation. Her colleagues ask Claude about donors all day and get answers from Raiser's Edge NXT, but she has not linked her own login yet. She needs to connect the Blackbaud connector as an individual user. She logs in to Claude with her enterprise account and opens the connectors directory. Next she searches for Blackbaud, opens its page and connects it to Claude. She then signs in with her Blackbaud ID and grants the permissions. When setup is complete, the connector shows as "Connected", which is her sign that it worked. From then on, Claude accesses only the data that her Blackbaud account authorizes.